An auction house's cataloging agent needs two abilities: producing spreadsheets of lots, and following the house's own uploaded rules for describing antiques. The developer typed the rules' friendly title as their identifier, copying the style of the spreadsheet entry.

In Claude Managed Agents both abilities are skills, instruction packages attached to the agent definition, but they are referenced differently. An Anthropic skill uses `type: "anthropic"` with a skill name such as `"xlsx"` as its `skill_id`. A custom skill uses `type: "custom"` with the skill ID from the Skills API, such as `"skill_abc123"`. In the TypeScript SDK:

```ts
const agent = await client.beta.agents.create(
  {
    name: "Catalog Agent",
    model: "claude-opus-5-6",
    system: "You catalog auction lots.",
    skills: [
      { type: "anthropic", skill_id: "xlsx" },
      { type: "custom", skill_id: "skill_abc123", version: "latest" },
    ],
  }
);
```

`version` is optional on both kinds and defaults to `"latest"`. `GET /v1/skills` lists skills if the ID has been misplaced.